**Changing only some fields of an external key config**

Editing part of an external key config in Anthropic's beta Organization API doesn't require resending every field, because omitted fields are left unchanged. A request can therefore carry just the values that need to change. It goes as a `POST` to `/v1/organizations/external_keys/{external_key_id}`, and this partial-update endpoint is called Update External Key.